Dmitri maintains his team's internal gateway. Users forward him two Claude Code messages, both ending in `The response above may be incomplete.`, and he needs to know what each says about the traffic.

A streamed response travels as a series of events that fill content blocks. `Part of the response never arrived` means an event was dropped between the API and Claude Code, so a later event referenced content that never came. Before v2.1.281, this ended the turn with `API Error: Content block not found`.

`The response stream was malformed` means an event arrived for a block that had already finished, or arrived damaged: invalid JSON, missing content, or content not matching the event's type. Before v2.1.284, invalid JSON arriving after completed thinking, text or a tool call showed the parser's raw error instead, such as one beginning `API Error: JSON Parse error`.